**If `scheduled_task_id` is null on a Compliance API remote session, that means no scheduled task was involved, correct?**

Not necessarily. On a remote session returned by `GET /v1/compliance/apps/sessions/remote` (a Cowork session running in an Anthropic-managed cloud environment), `scheduled_task_id` is null when no task is recorded, even if a task started the session or ran in it. Null tells you only that the record is absent.

When the field is set, it holds the ID of the scheduled task whose run started the session, and that ID has the prefix `trig_`. A populated value doesn't guarantee a live task either: the task that it names may no longer exist.